# Worked example: reconciling skill spend with organization totals

An analyst at a Claude Enterprise organization calls the Claude API's beta Get Skill Usage endpoint with a `read:analytics` key. All figures below are illustrative.

```
GET /v1/organizations/analytics/skills?date=2026-07-14
GET /v1/organizations/analytics/skills?date=2026-07-14&group_by[]=user_id
```

**Converting units.** One skill's ungrouped row shows `estimated_overage_spend` of "1250", `attributed_list_price` of "4000" and `currency` of "USD". The amounts are decimal strings in the currency's minor unit, so they mean $12.50 and $40.00; the overage estimate may also include fractional cents. The uppercase ISO-4217 `currency` code is "USD" whenever at least one amount is populated and null when neither is.

**Comparing with spend reporting.** All skill rows together show $310 of estimated overage, while spend reporting shows $420. The comparison is legitimate, because the field allocates each member's daily post-discount, pre-credit metered overage across that member's skills, on the same cost basis as spend reporting and the Cost & Usage API. The shortfall is expected too: spend with no skill attribution, including member-days without any skill invocation, is not represented, so skill rows cannot exceed those totals.

**Setting list price aside.** The $40.00 figure has no place in this reconciliation. `attributed_list_price` is the undiscounted rate-card value of attributed member requests however they were funded, including seat-covered usage that the overage field omits. It does not tie to billed spend or spend reporting.

**Checking the per-member view.** In the second response, each row's `estimated_overage_spend` is that user's own attributed spend. For the same skill the rows total $11.80, under the ungrouped $12.50. Requests with `group_by[]` or `filter[]` exclude spend attributed to a member–skill pair with no counted usage that day, so either amount can fall below its ungrouped value.